Banning new tests outright was one developer's answer when her Claude Fable 5.1 agent kept adding test files to a language flashcard app. The ban is too blunt, since the repository tests every scheduling change and she still wants the agent to check its work.

Anthropic's scope instruction for Claude Fable 5.1 separates verifying from committing. The relevant part reads:

```text
Verify your work however you like; scratch scripts and quick checks need not be kept. Commit tests only where the task asks for them or this repository already keeps tests for this kind of change, sized like the neighboring test files — roughly one focused test per stated behavior — and don't turn scratch checks into additional permanent test files.
```

Throwaway scripts stay allowed. A scheduling change gets committed tests, because the repository already tests that kind of change, at about one per stated behavior and similar in size to the neighbors. An untested kind of change gets none unless the task requests them.